**Since the Access Transparency log follows C2SP tlog-tiles, will any library for that standard do for a home-grown verifier?**

Not any. Choose a tlog-tiles library that supports ECDSA note keys. With that in place, an implementation written instead of `axt-verify` should follow Anthropic's verification checklist for the transparency log (in beta), in order: check keys against the published fingerprints, establish the latest checkpoint, compare its origin line, verify its signatures, prove append-only growth, prove each event's inclusion, re-check events seen before, and save the checkpoint and event records.

Maintenance becomes yours too. Your verifier needs a new leaf version's fields, and the rule for which entries to rebuild, before your log starts writing that version.